# Design note: three places where Claude apps gateway traffic can reach Anthropic

A Claude apps gateway deployment has three distinct origins of outbound data, and treating them separately keeps an egress inventory accurate.

**The inference path.** Prompts and completions travel from the Claude Code CLI through the gateway to whichever upstreams the operator configures. With the Anthropic API among those upstreams, the data-handling agreement that the organization already has governs this path.

**The host process.** The gateway runs inside the Claude Code CLI as `claude gateway`, which sends Anthropic no telemetry. Images pinned to a version before v2.1.227 behaved differently in two ways. They sent startup telemetry such as the product version and platform, and operators disabled it by putting `CLAUDE_CODE_DISABLE_NONESSENTIAL_TRAFFIC=1` in the container environment. They also made one `HEAD` request at boot to `/api/hello`, aimed at `https://api.anthropic.com` or at `ANTHROPIC_BASE_URL` if the environment defined it. That request held no body and no credentials. It was skipped when a proxy variable such as `HTTPS_PROXY` or an mTLS client certificate was set, and its response was ignored, so a firewall block on it did the gateway no harm.

**Developer feedback.** A CLI that is signed in to a gateway disables the rating upload together with its analytics streams, which keeps survey ratings from reaching Anthropic. Transcript sharing stays local too. A Yes on the survey's transcript-share prompt produces a file under `~/.claude/feedback-bundles/` in place of an upload.

Developer machines also make other requests outside the gateway, such as version checks and plugin marketplace fetches, which have their own controls.